Before shipping a settings panel for a logistics dispatch agent, a developer wants to know which switches would make the Claude API reprocess the whole cached prompt and which cost less.

The prompt cache has three tiers, in render order: tools, system, messages. A change invalidates only its own tier and the ones below it. Editing the system prompt therefore keeps the tools cache, and changing message content keeps both tools and system.

Two changes invalidate all three tiers and force a full rebuild on every model: a model switch, and a change to tool definitions, whether adding, removing or reordering them. Her "choose model" and "enable extra tools" switches fall in that group. One case is model-specific: `thinking` or `effort` changes always invalidate the messages cache, and they also reach tools and system on models that render the thinking configuration first.